# Worked example: what a nightly reviewer can cost

A team schedules `scheduled_review.py`, the Python Claude Agent SDK script from the Claude Cookbook's scheduled repository reviewer, to run every night. Before enabling the cron entry, they want a ceiling on monthly spend.

**Finding the limits.** The script's `max_turns` and `max_budget_usd` bounds sit at the top of the file. The team reads those values and ignores the ones in the recipe's notebook cells, which fit only the three-file sample repository. The script's defaults are the ones with room for a real codebase.

**Picking the cap that matters.** The budget is a runaway backstop, and it is split in two just as the turn caps are. `FIRST_RUN_BUDGET_USD` governs the baseline review, the cold run that starts with no saved session. `FOLLOW_UP_BUDGET_USD` governs every follow-up run. A schedule multiplies the follow-up cap, since that is the run that repeats.

**Doing the arithmetic.** At the defaults, a nightly job's worst month comes to about 30 × $0.50 = $15, plus the occasional cold rebuild of the baseline. That number is a worst case: the recipe's recorded runs cost a few cents each.

**Tuning the ceilings.** Each run's summary line includes a `cost_usd` figure. The team watches it across a few cycles and sets both caps to fit what they see. They treat `cost_usd` as a client-side estimate, because it is not billing data.

**Lowering the cost per run.** The SDK's `effort` option is one more cost lever. The recommended value for agents that only read files is `"low"`, and this reviewer only reads files, so the team uses it.